**Q: I mostly ride and run, and I assumed the komoot connector for Claude was a hikers-only thing. Am I wrong about that?**

You are mistaken on that point. The komoot connector lets Claude find routes for four activities: hiking, cycling, running and mountain biking. Your two sports are both on that list, and mountain biking is named separately from cycling. The routes come from komoot's route library, which the Claude marketplace listing describes as community-verified, so Claude is looking up entries in that library when it uses the connector. komoot itself is built around discovering outdoor routes and points of interest near any location, and the connector's route tool is named `find_routes_by_location`.